**Pointing a technician to the right pages**

Field technicians at a heating company ask questions about a long boiler manual through an app that Sam built in Python on Claude via Google Cloud's Vertex AI. They like the answers but want to open the PDF at the relevant spot instead of scrolling through the whole file.

Claude's citations feature supplies the location. With a `title` and `"citations": { "enabled": True }` on the PDF's document block, each citation includes two page fields. `start_page_number` is the page where the cited text begins, and `end_page_number` is the page where it ends. A passage running from page 41 onto page 42 can be labeled with that range, and Sam can display it next to the answer. These page fields apply to PDF documents; plain text documents return `CitationCharLocation` objects with character positions instead.